**`cmek_key_disabled`: meaning, message and first two checks**

`cmek_key_disabled` signals, with status 400, that your key management service refused Anthropic's call to a customer-managed encryption key (CMEK). Claude Platform requests that fail this way after setup carry this text:

```text
Customer-managed encryption key is disabled or revoked. Re-enable the key to restore access.
```

See first whether the key is disabled. If it isn't, see whether Anthropic's access to the key was removed; your setup page shows the access Anthropic needs. After you fix the cause, two limits apply when access returns.